Define first, run second: that is the order of work when an Anthropic SDK is to execute Claude's tool calls for you. The definitions come from SDK helpers, for example `betaZodTool()` or `betaTool()` in TypeScript, `@beta_tool` in Python, or `BetaRunnableTool` in C#. The finished tools are then passed to the component that executes them whenever Claude calls one. In TypeScript, the handoff is the `tools` array given to `client.beta.messages.toolRunner()`. That component is the tool runner, which is in beta.